**Worked example: reviewing last month's spending in the Claude Console**

Priya holds the Billing role in her company's Claude Console, one of the three roles (with Developer and Admin) that can see cost reporting. Her finance lead wants last month's Claude API spending, overall and for the model that the team uses most.

She opens the Cost page at platform.claude.com/cost and makes three selections. For Workspace she picks "All Workspaces", for model she picks "All Models", and for the period she picks last month. The chart, the token cost, and the tool use costs all update to match.

The first figure she records comes from the total cost statistics, which give total spending for the selected period. The team's application uses web search and code execution, and the costs of both are included in that total.

Next she looks at the daily cost chart, which shows how spending moved over the month. A few days stand above the rest, and she notes their dates for the engineering team.

For the second figure she changes only the model selector, replacing "All Models" with the team's main model. The Cost page shows spending for an individual model as well as for all models combined, so the page now reflects that model alone. Choosing a single Workspace in place of "All Workspaces" would narrow the view further, and selecting another month would show that month's costs for comparison.

To finish, she uses the export button to download the cost data as a CSV file for the company's records.